**Choosing a transport for Zoom over MCP**

A client that needs to connect to Zoom over the Model Context Protocol (MCP) has a preferred route and a backup. The preferred route is Streamable HTTP at `https://mcp-us.zoom.us/mcp/zoom/streamable`, and the backup is SSE at `https://mcp-us.zoom.us/mcp/zoom/sse`. These two URLs belong to the hosted Zoom MCP server. The zoom-mcp skill in the partner-built Zoom plugin for Claude labels the first "recommended" and the second "fallback".